**What's the CloudFormation sequence for EFS customer-owned storage, and how do I know the deploy worked?**

For Enterprise Frontier Safeguards (EFS, in beta), where customer-owned storage keeps Sealed Safety Data in your own Amazon S3 bucket, put the CloudFormation file from the Claude Console's **Connect storage** dialog into an empty folder. From that folder, check which AWS account your terminal is using:

```bash
aws sts get-caller-identity
```

The output must show the account that will hold your bucket. Then, in the same terminal, paste the dialog's deploy command exactly as displayed; your values are already in it, and the stack name must stay unchanged. You'll know it worked when the command prints `Successfully created/updated stack` along with your stack's name.